Drafting and sending email from Claude is covered by a group of tools within a set of 24. For drafts there are `create_or_update_draft`, `get_draft`, `list_drafts` and `discard_draft`. For sending there are `send_draft`, `get_draft_send_status` and `undo_send`. All of these names appear in the tool list of Superhuman Mail, a Gmail and Outlook plugin in the Claude marketplace.